**As I understand it, the brand-guidelines skill paints every non-text shape Anthropic orange, since that's the primary accent. True?**

Not quite. Orange is the primary accent, but the brand-guidelines skill in Anthropic's anthropics/skills GitHub repository doesn't use it for every shape. Non-text shapes take their color from all three accent colors, and the skill cycles through orange (`#d97757`), blue (`#6a9bcc`) and green (`#788c5d`). The stated purpose of the rotation is that it "Maintains visual interest while staying on-brand". A set of several shapes therefore ends up with a mix of the three accents instead of one uniform orange.